**`SPEC.md` after a Claude Code interview**

`SPEC.md` is the specification file that Claude Code writes when you ask Claude to interview you about a feature and save the result under that name. Once it exists, the next step is to open a fresh session and build from it. The build then begins with a clean context and a written definition of done. The file has a second use later on: it is what you point a reviewer at when the work is checked.